**Leftover request options that can cause errors**

Two things copied over from a Claude Opus 5.5 integration deserve review. Batch jobs sized for extended output must come down to the standard limit on Claude Opus 5.6, since a higher `max_tokens` (Java and PHP: `maxTokens`; C# and Go: `MaxTokens`) is an error there; the beta header that permitted more, `output-300k-2026-03-24`, is ineffective on this model. Requests for fast mode also need attention: where the mode isn't available for a given Claude Opus 5.6 request, the setting `speed: "fast"` leads to an error.